**Comparison: the three places HCLTech planned to use Claude**

Under the partnership that Anthropic announced on October 21, 2026, the technology company HCLTech was bringing Claude into three parts of its business. All three were being designed with guardrails and human review, but they differ in what they are and in the role that Claude was to play.

| Place | What it is | What was announced |
|---|---|---|
| Anthropic Business Unit and Center of Excellence | A dedicated unit and center at HCLTech | HCLTech would build agentic solutions on Claude for clients through it. |
| HCLSoftware products | Software products from HCLSoftware, which became an Anthropic independent software vendor (ISV) partner | Claude was to be embedded in select products. |
| AI Force | The platform HCLTech uses to run IT services for clients | Claude and Claude Code would be integrated into it. |

The Center of Excellence is the one whose stated tasks concern people and organizations. Anthropic said that it would train client workforces, help engineering teams take up AI-native practices, and build the organizational controls for running agents safely at scale.

HCLSoftware's part concerns products. The plan covered select products rather than the whole range, drawn from four areas: cybersecurity, automation, business process applications, and application development.

AI Force concerns services that HCLTech itself delivers. It is the means by which the company provides IT support, code remediation, and digital employee services to the enterprises that it serves.